"Emergent Stillness", "Organic Turbulence" and "Quantum Harmonics" are sample names for a generative art movement, and each fits the 1-2 word limit that Claude is given for naming one. Once the movement has a name, Claude is to set out its philosophy in 4-6 paragraphs, described as "concise but complete". These instructions belong to the algorithmic-art skill, which Anthropic provides in the anthropics/skills GitHub repository for creating art with p5.js.